A hobbyist who catalogs vinyl records has written a small MCP server that reads her collection files from her own laptop. She wants to package it so friends can install it without setting up Node, and she needs to know what the package's description file must contain.

The answer is in the `build-mcpb` skill, part of the `mcp-server-dev` plugin in the GitHub repository anthropics/claude-plugins-official. That skill packages a local stdio server with its runtime as an MCPB bundle. It includes a reference file, `manifest-schema.md`, which documents version 0.4 of the MCPB manifest schema: the top-level fields, the `server` launch configuration, the `user_config` install-time settings and the `compatibility` requirements. The reference is validated against `github.com/anthropics/mcpb/schemas/mcpb-manifest-v0.4.schema.json`. She can find it at `plugins/mcp-server-dev/skills/build-mcpb/references/manifest-schema.md` and start from its minimal valid manifest.